**Q: Our CRM shows that the numbers moved, but the reasons are scattered. Market research is in Google Drive and launch plans are in Asana. Can Claude look across all of it?**

It can, if you add those connectors in Claude.ai alongside your CRM connector. Each connector gives Claude access to data in one more tool, so it can correlate additional factors with sales performance. Two examples fit your setup. While analyzing win rates, Claude can pull competitive intelligence from Google Drive to work out what is influencing deals. It can also cross-reference Asana milestones with pipeline velocity to show how product launches affect sales momentum. Name the tools and the comparison you want in your prompt.